**Letting Claude Code reach one outside folder while a block is on**

*I turned on the setting that stops Claude Code reading outside my project, but it needs one shared folder. I added an allow rule and it still refuses. What gives?*

Allow rules can't help here. While `permissions.blockReadsOutsideWorkingDirectories` or `permissions.blockWritesOutsideWorkingDirectories` is `true`, no allow rule gets Claude's file tools past the block. To let Claude reach that one directory, make it a working directory. You have three ways to do so:

- Inside a running session, type `/add-dir <directory>`.
- At launch, pass `--add-dir <directory>`.
- List the folder under `additionalDirectories` in your user settings or in managed settings.

```bash
claude --add-dir /opt/shared/docs
```

This approach works the same way for the read block and the write block.